**MCP servers from copied plugins, Settings > Developer, and host configuration in Claude Desktop**

Three kinds of MCP server run on the SSH host, not on the user's device, in a Claude Desktop SSH remote session:

- A server in a plugin outside the `org-plugins` directory that Claude Desktop copies to the host.
- A local server that a user added under **Settings > Developer**.
- A server in Claude Code's own configuration on the host, such as the SSH user's `~/.claude.json` or a project's `.mcp.json`.